Rosa runs a three-person accounting practice in a market town, and half her clients are cafés and shops that ring up sales on Square. Each month she copies their takings into whichever ledger the client uses, and she wonders whether she could do that work by asking Claude.

NumbersGame MCP Square, also called Numbers Game – Square, is a plugin listed in the Claude marketplace for this job. It lets an accounting firm book each client's Square point-of-sale activity into that same client's books, in QuickBooks Online or in Xero, from inside Claude. It also lets the firm manage the client's Square invoices and subscriptions. For Rosa, a bakery on Xero and a florist on QuickBooks Online are both covered, each with its Square activity going into its own books.